Showing 15.0% instead of 0.15 is the required treatment for rates and ratios in an investment committee data pack built in Excel. Margins, growth figures, yields, returns, utilization and occupancy all fall in this group, and each is formatted as `0.0%`, giving one decimal place. The requirement is Rule 3 of the essential rules that Anthropic wrote for Claude in the datapack-builder skill, one of the skills in its Investment Banking plugin.